**Q: My SSH host is set up in Windows, but the Linux version of Claude Science running in WSL won't let me add it. Shouldn't it pick up my Windows config?**

It doesn't. Under Windows Subsystem for Linux (WSL), Claude Science reads the SSH settings in Ubuntu's `~/.ssh` and ignores the ones in Windows. Copy the host's entry from `C:\Users\<you>\.ssh\config`, along with its key file, into Ubuntu's `~/.ssh` folder. Then run `chmod 600` on them.

This fix is for the standalone Claude Science app, which has closed. Access ended on December 16, 2026 (January 8, 2027 for Enterprise), and Claude Science is now in Claude.